Cutting latency and token spend does not have to cost Claude its ability to reason. A support tool built on the Messages API with Claude Sonnet 5.5, for example, may want cheaper replies yet still receive the rare ticket that needs real thought. Switching thinking off would leave that ticket with no up-front reasoning. The setting that makes responses faster or cheaper while letting Claude think about the unusual hard case is effort, turned down.